# Design note: credential lifetime for a Claude Tag AWS connector

**Question.** Should a Claude Tag custom connector of the **AWS SigV4** type hold long-lived IAM credentials or temporary credentials from AWS STS?

**What the form stores.** It takes an **Access key ID** (the access key of an IAM user or role), the matching **Secret access key**, and a **Session token**. The token is optional and matters only for temporary STS credentials. **Allowed websites** holds the AWS service endpoint host, such as `s3.us-east-1.amazonaws.com`.

**Option A: a dedicated IAM user with long-lived credentials.** This is the preferred setup where it is possible. **Session token** stays empty.

**Option B: temporary STS credentials.** They work, but their expiry follows their own schedule, and the connector stops functioning when they lapse. Each rotation requires someone to re-enter all three values.

**Failure signs to put in the runbook.** Two AWS errors point to different credential problems:

- A token error such as `InvalidClientTokenId` appears when the session token was dropped or has expired. AWS doesn't report this case as `SignatureDoesNotMatch`. The remedy is to rotate the access key ID, secret access key, and session token.
- `SignatureDoesNotMatch` means that what AWS received isn't what Agent Proxy, the component that signs outbound requests, signed. One cause is a key ID and secret that belong to different IAM identities. This can follow a partial update, because the form is write-only.

**Decision.** Use Option A where possible. Under either option, treat the credential fields as one unit and re-enter them together on every change.